**Availability and data handling of vaults in Claude Managed Agents**

A vault lets an application register an end user's credentials for third-party services once and reference them by ID when it creates a session. The feature belongs to Claude Managed Agents and shares that product's release status and data-handling terms.

*Release status.* Vaults are in beta on every model. Requests carry the beta header `managed-agents-2026-04-01`.

*Platforms.* The feature is reached through the Managed Agents API. Three platforms offer it, each in beta: the Claude API, Claude Platform on AWS, and Claude Models on Google Cloud (Anthropic managed).

*Zero data retention.* Vaults do not qualify for zero data retention (ZDR). One exception exists: self-hosted Managed Agents under Legacy ZDR. Sessions in Managed Agents are stateful resources, and a session's transcript persists until you delete it.

*HIPAA.* Vaults are not eligible for HIPAA. This is not particular to vaults; the ineligibility extends to all sub-features of Managed Agents.

*Endpoints covered.* The ZDR and HIPAA terms above apply to these endpoints:

- `/v1/agents`
- `/v1/sessions`
- `/v1/environments`

In practice, an application that creates a session with a vault attached is using a beta feature on any of the three platforms, and the transcript of that session stays stored until the application removes it.